**What fields will I see on each item when I list the domains of a Claude Tag Bundle?**

Each item is a Bundle Domain object. In Anthropic's example response for List Bundle Domains, a beta Claude API organization endpoint, the object has eight fields: `id`, `action`, `bundle_id`, `created_at`, `match`, `read_only`, `type` and `updated_at`. The sample `id` is `apr_01SvpyRQK3nN6eH9uhRA7n1q`, and `bundle_id` is `capp_011CZkZjLP1cWxj5EtMmdgbq`. The `type` field has the value `"bundle_domain"`. Both timestamps in the example are `2026-12-01T17:00:00Z`, and `read_only` is `false`. Two of the fields, `action` and `match`, are nested objects rather than plain values. These items arrive in the response's `data` array.